**Q: Before I try the scheduled repository reviewer notebook, what does a healthy first run look like? Should my output match the published one exactly?**

The recipe (Claude Cookbook, Python Claude Agent SDK, published August 26, 2026) recorded this cold run, meaning a run with no `resume` set:

```
RUN-1 session=2d83a97b-27ff-403e-a067-2fb5b6474d9b subtype=success turns=10 denials=3 cost_usd=0.0278 tools_attempted=Glob,Read,StructuredOutput
VERDICT: concerns
```

The agent ended with `subtype=success` after 10 turns and 3 denials, and it attempted `Glob`, `Read` and `StructuredOutput`. It returned one finding per planted defect: F1 for the missing zero guard in `app/math_utils.py`, and F2 for the environment leak in `app/config.py`.

Your output can differ. One defect can split into more than one finding, and the denials depend on which paths and patterns the agent tries first. Expect `subtype=success`, `VERDICT: concerns`, and finding lines covering both defects.